A paraplanner is pulling together a review for a retired couple when he finds that the firm's planning software can't be reached, and the lead advisor doesn't have the latest plan figures. He wonders whether the finished document will contain an estimate in their place.

The `/pre-meeting` skill in Anthropic's Claude for Financial Advisors plugin tells Claude never to fabricate performance numbers, plan probabilities or client details. If a source is unavailable and the advisor can't provide the data, that section of the prep document is shown as pending. Here the plan snapshot would normally come from the planning platform (MoneyGuide), so the affected section is marked pending rather than filled. Research can't close the gap either: a finding from the research platform never fills a missing household, portfolio, plan or meeting fact.